Mei is joining token usage to activity data by team and has begun stripping prefixes from team IDs to make them match. That step is unnecessary. In the legacy Claude Enterprise endpoint `GET /v1/organizations/analytics/usage_report` (API key with `read:analytics`), `group_by[]=rbac_group_id` fills the `rbac_group_id` field with the RBAC group (team) in the tagged `rbac_group_...` spelling. The activity resources use the same spelling, so a team has one ID across resources, and it round-trips as a filter value:

```bash
curl -G https://api.anthropic.com/v1/organizations/analytics/usage_report \
    -H "Authorization: Bearer $ANTHROPIC_API_KEY" \
    -d 'starting_at=2026-09-01T00:00:00Z' \
    -d 'rbac_group_ids[]=rbac_group_012rppKaSVsmTo6NqRDXQXNF'
```

In grouped results, a null value is the single unassigned row, covering users in no group on that UTC day. New integrations should use `GET /v1/organizations/analytics/usage`.